**`thinking_mismatch_allowed` counts are a floor**

`thinking_mismatch_allowed` entries come back from the Claude API when a request sends the preserved-thinking header, leaves the `drop_block`/`error` field unset, and replays thinking whose history was edited. Their count is a lower bound on what `drop_block`, the setting that removes mismatched thinking blocks, would take out. Logging them is worth doing before a `drop_block` replay, but expect that the replay may remove more. On models that enforce the check by default, such as Claude Mythos 5.2, the header alone gets a 400.